**One feature, different answers per arrangement**

The advisor tool on the Claude API's `/v1/messages` endpoint is eligible for zero data retention (ZDR) but not for HIPAA readiness, while the Files API at `/v1/files` is eligible for neither. Answers like these are written as "Yes", "Yes (qualified)" or "No", and they cover legacy ZDR (Legacy ZDR), the beta Enterprise Frontier Safeguards ZDR (EFS ZDR) and HIPAA readiness. They come from the feature eligibility tables, which sort features into the categories of the Features overview.